**Someone attached a Bundle to a project, and now my script can't touch its plugins. Is the Claude Tag API locked out entirely?**

Almost. A project is one of the attachments that the Claude Tag API (beta, Claude Enterprise only) doesn't support editing. Others include the organization, an environment, a member's account, a member's one-to-one chat with Claude, and an Enterprise Grid as a whole.

A change request for such a Bundle fails with `400` and the code `bundle_attachment_not_supported`. That happens even if the request would leave everything as it is. One operation stays open: you can still delete the Bundle's credentials through the API. Make the plugin edit, and any other change, in claude.ai.